**Deciding who can view, comment on, or edit work made in Claude**

One teammate may only need to see a deck, another may need to leave comments, and a third may need to change it. The person who shares the work sets that access individually for each name or email added. View, comment, and edit are the choices for designs and decks, whereas a doc can be shared for viewing or editing only. These per-person settings are how sharing works for design, deck, and doc artifacts on Claude's paid plans, and people without a Claude account cannot open what was shared.